An operator looking for a place to enter an OAuth client secret for workload authorization grants on self-hosted Claude Managed Agents won't find one. There is no secret, because the agent identity signing key does the job of authenticating the client. What the operator can supply, when an authorization server works only with registered clients, is the client ID. That value goes in the optional `client_id` field of the matching entry in `agent_identity.wag.authorization_servers`, the file-only list of authorization servers that are asked for an agent's access token.